**Message threads: retry in a new thread**

Message threads can retain a response that stopped with `schema_enforcement_failed`, the structured outputs mismatch stop reason on Claude models later than Claude 5.5. For that reason, the retry belongs in a new create request, starting a new thread without the failed response. Streaming differs as well: if a thread's stream has already sent part of a strict tool call, it ends with an `error` event.